**Giving a Claude Desktop SSH session access to a remote Mac's network**

When commands in a Claude Desktop SSH session fail with `No route to host` while contacting devices on a remote Mac's local network, the fix needs three things: macOS 15.5 or later on that Mac, one of its administrators, and a restart. Weigh one side effect first, which is that all programs on the Mac gain access to the network, the session being only one of them. Ask the administrator to add the network to the Mac's allowed local networks, then restart the Mac.